Claude can build interactive learning tools from a prompt written in a conversation. Examples include anatomy explorers, chemistry diagrams and historical timelines, each a working tool that lets a learner engage with the material directly. How sophisticated the result is depends on how precise the prompt is: Claude builds from what the request pins down, so a prompt that names the data, the interactions and the design standard shows those choices in the finished tool.